`gateway.replicaCount` is a Helm value for a Claude Enterprise MCP tunnel, and its default is 2. It matters when you add another install of a tunnel that already exists. Each pod runs a tunnel client, and all installs combined must stay at three tunnel clients at most. Add the value to the new install's `values.yaml`, which otherwise repeats the tunnel's ID, domain, and routes.

```yaml
gateway:
  replicaCount: 1
```